Skill atrophy is something Anthropic's learning materials try to prevent by prompting people to go on practicing the skills they care about. One example is a set of legal use cases that pairs instruction in Claude with reflection on what work a person should keep. The same principle, that AI education should increase human agency, led Anthropic to center lessons on problems faced at work and in life more than on product features. That is how Claude Academy is organized.